**A trailing hyphen, a two-letter name and other slips**

`claude-retention-` ends in a hyphen and `cr` is too short, so neither works as an Amazon S3 name for Enterprise Frontier Safeguards (EFS, in beta) customer-owned storage. The allowed length is 3 to 63, the characters are lowercase letters, digits and hyphens without dots, and both ends must be a letter or digit. Global uniqueness is required too. A name already used by one of your own buckets should be avoided whenever the Claude Console's setup file does the creating. These limits govern `provider_config.bucket_name` in the Admin API registration.